**Matching a teammate's role to access in a Claude project**

On a Team or Enterprise plan, a colleague who only needs to read a shared Claude project's contents and chat using its knowledge, without altering anything, fits the "Can view" level. Someone who will rewrite instructions, refresh the knowledge base or manage other members needs "Can edit." Full control, including the decision between sharing with chosen people and opening the project to the whole organization, rests with the person who created it, and that third level is called Owner.